**Our gateway reads its key from a custom header. If I rename the header in self-hosted Claude Managed Agents, will "Bearer" still be stuck in front?**

No. Under any header other than `Authorization`, the default is no scheme, so no word precedes the credential.

Two settings control this with `inference.provider: gateway`. `inference.credentials.send_as.header` names the request header that carries the credential and defaults to `Authorization`. `inference.credentials.send_as.scheme` is the word placed before the credential, and it defaults to `Bearer` under `Authorization`.

If your custom header does need a prefix, set the scheme yourself. The header name below is an example:

```yaml
inference:
  credentials:
    send_as:
      header: X-Gateway-Key
      scheme: Bearer
```

Omit the `scheme` line to send the bare credential under that header.